Anthropic's use-case guide on legal summarization shows how to summarize legal documents with Claude. The summaries serve two aims: extracting key information from the documents and expediting research. Like the Claude Platform guides on ticket routing, customer support agents, content moderation, and commerce agents, it is an in-depth production guide to building a common use case.